**I'm writing a parser for the response. What comes back after enabling a federation rule for a workspace?**

The Claude API's Add Federation Rule Workspace endpoint (`POST /v1/organizations/federation_rules/{federation_rule_id}/workspaces`) returns a `FederationRuleWorkspace` object with six fields. `type` is the constant `"federation_rule_workspace"`. `created_at` is a date-time string, such as `"2024-10-30T23:58:27.427722Z"`, marking when the workspace was enabled for the rule. `federation_rule_id` and `workspace_id` are the tagged IDs of the rule and the workspace. `created_by_actor_id` identifies the actor that enabled the workspace and is a string or null. `workspace_name`, the display name, is also a string or null; it is populated when listing and null in the enable response. Your parser should treat those last two fields as nullable.